**New sandbox pods stop running sessions after a config change**

A game studio uses self-hosted Claude Managed Agents on Kubernetes to rewrite localization files. Months ago the team built its own sandbox image with extra text tools. Today an engineer switched on the feature that moves files into and out of sandboxes, and now no freshly created sandbox pod can run a session, whether or not the session involves files.

The older image explains the symptom. File copying, part of the Files API preview on self-hosted servers, requires that every sandbox image be built with the scripts and the `ant` version shipped in the archive of your release. Custom images are included in that rule. A new sandbox pod based on an earlier image can't run any session at all. The studio should rebuild all of its sandbox images from the release's archive, and the correct order is to do so before copying is turned on.